Unlink is the action that removes an app's ongoing access to Claude account details granted through Sign in with Claude (beta). In Claude, go to Settings > Account; in the Claude Console, go to Settings > Profile. Find "External apps you signed in to with Claude," open the menu next to the app, select "Unlink," and click "Unlink" again to confirm. Afterward the app can't check the user's Claude details again. The user's account and data with the app aren't deleted, and the user isn't logged out of it.